Forty thousand Claude requests are well under the count limit for one asynchronous submission, yet they can still be too much if each one carries a long document. Two numbers matter when packing requests together: the count, capped at 100,000, and the total size, capped at 256 MB. These are the ceilings on a single batch in the Message Batches API (`POST /v1/messages/batches`).